**Q: The create-workspace call has two storage fields. Does my customer need two buckets? I'm writing this in Go.**

One bucket covers both. For an Enterprise Frontier Safeguards (EFS) workspace on Claude Platform that is linked to a customer holding their own bucket, the Admin API call takes the same registered bucket in `safeguards_storage` and in `transcripts_storage`. That holds for Amazon S3 and for Google Cloud Storage.

In the Go SDK, the fields are `SafeguardsStorage` and `TranscriptsStorage`, and C# spells them the same way. Java and PHP start them in lowercase: `safeguardsStorage` and `transcriptsStorage`. Fill in both, and make the request with a credential that can attach storage.